**Got a researcher agent already. Python for a lead that delegates to it? And must they use the same model?**

In Claude Managed Agents (beta), reference the researcher by ID in the lead's `multiagent` block, under `subagents.predefined_agents`:

```python
lead_agent = client.beta.agents.create(
    name="lead",
    model="claude-opus-5-6",
    tools=[{"type": "agent_toolset_20260401"}],
    multiagent={
        "type": "multiagent_20261001",
        "subagents": {
            "type": "enabled",
            "predefined_agents": [{"type": "agent", "id": research_agent.id}],
        },
    },
)
```

Here `research_agent` is the object returned when you created the researcher. The models can differ, because a predefined agent runs on its own configuration: the lead can use `claude-opus-5-6` while the researcher uses `claude-haiku-5-5`. With no `version` in the entry, the reference pins to the researcher's latest version at the time the lead is created. On Amazon Bedrock the `multiagent` block takes only the `coordinator` type, so `multiagent_20261001` is unavailable there.